**Code review: a Claude Code user settings file**

A teammate submitted this `~/.claude/settings.json` for Claude Code:

```json
{
  "keybindingFlavor": "readline",
  "maxProseWidth": 32,
  "footerLinksRegexes": [
    {
      "type": "regex",
      "pattern": "(?<key>([A-Z]+)+-\\d+)",
      "url": "https://issues.example.com/browse/{key}"
    }
  ]
}
```

**`pattern`: must change.** `footerLinksRegexes` turns regex matches in turn output into clickable footer badges. Claude Code runs each `pattern` on the main thread when a turn completes, so the UI is blocked for as long as the regex runs. The group `([A-Z]+)+` nests one `+` inside another, like `(a+)+$`, and nested quantifiers can take exponentially long on certain inputs and freeze the session. Keep the pattern linear, with no nested `+` or `*`: `\\b(?<key>PROJ-\\d+)\\b`.

**`url`: fine.** The origin is written literally and `{key}` fills a path segment. Captured values are URL-encoded, and the built URL has to share the template's literal origin, so a capture can serve as a path segment or query value but can't redirect the link elsewhere.

**`maxProseWidth`: must change.** This key (v2.1.282 or later) caps how wide the prose in Claude's responses runs. It takes a whole number of terminal columns, at least `40`, and Claude Code ignores any other value, including `32`. Use `80`, or remove the key, whose unset default wraps prose at the terminal edge.

**`keybindingFlavor`: can be removed.** In v2.1.238 through v2.1.260, `"readline"` made `Ctrl+W` delete back to the previous whitespace instead of only the previous word. The key has been deprecated since v2.1.261 and does nothing, because the prompt's word-editing keys always follow readline conventions, as in Bash. Claude Code still accepts it, so the file remains valid if it stays.